To stop `/loop` from scheduling work in a Claude Desktop SSH remote session, the Claude Code engine on the host has to start without Claude Code's scheduling tools, which happens when `scheduledTasksEnabled` is `false` at engine start. Two gaps remain. Engines that were running beforehand hold on to the scheduling tools until Claude Desktop swaps them for new ones, and a turn (Claude's work until it finishes responding) can still begin from other events, such as a background command finishing.